**With Configure Memory added, can I just ask Claude what it has on me?**

Yes. The Configure Memory plugin from the Claude marketplace lets you ask Claude what is in your Configure profile, which is the portable memory that the plugin connects Claude to, and Claude shows it to you. Claude can also search that profile. When you want help that depends on something you saved earlier, such as a preference about how you like to work, Claude can look for the relevant memory. The plugin's tools include configure_profile_read and configure_profile_search.